The Claude API, Claude Platform on AWS and Claude Models on Google Cloud (Anthropic managed) have identical availability for PDF support, the feature through which Claude analyzes text, charts and tables in PDF files. On each of the three it is available through the Messages API and through Managed Agents, for all models. None of them carries the base64-only condition that applies on Amazon Bedrock and on the Google managed offering of Claude Models on Google Cloud.